Gareth administers a dozen repositories and has been copying one permissions block, with write access to code, issues and pull requests, into every Claude workflow. One of those jobs only summarizes commits and issues. A teammate also suggests merging Claude's pull requests unread to save time.

Two security practices for the Claude Code GitHub Action apply. First, grant each workflow only the permissions it needs. A workflow in which Claude implements changes from `@claude` mentions uses `contents: write`, while a daily report job gets by with this:

```yaml
permissions:
  contents: read
  issues: read
  id-token: write
```

The `id-token: write` entry is required for the action's default GitHub App authentication. Second, review Claude's changes before merging, so Gareth should turn down his teammate's shortcut and have someone read each pull request.